**Model-by-model notes on Claude's thinking behavior**

Advice about thinking does not transfer cleanly between Claude models. Two settings matter throughout: the `thinking` parameter (`Thinking` in the C# and Go SDKs) and `effort`, which guides how deeply Claude thinks.

| Model | With `thinking` omitted | How to reduce thinking |
| --- | --- | --- |
| Claude Opus 4.6 | Off | Lower `effort`, or add explicit instructions that constrain reasoning |
| Claude Sonnet 5.6 | On | Try `low` effort first, then add the prompt tested on that model |
| Claude Fable 5.2 | On | Lower the effort level instead of prompting |

**The default.** Leaving out the parameter turns thinking on for Claude 5 and later models and for Claude Mythos Preview. For every other model it stays off. Whether thinking can be disabled at all, and at which effort levels, differs from model to model.

**Claude Opus 4.6.** This model might think extensively in some cases, which inflates thinking tokens and slows responses. A useful instruction tells it to pick an approach, commit to it, and reopen the decision only when new information directly contradicts its reasoning.

**Claude Fable 5.2 and Claude Mythos 5.2.** Under adaptive thinking, where Claude determines how much reasoning a request needs, higher effort and harder queries bring more reasoning, and easier queries can get a direct answer. The frequency of direct answers varies by model, and at `high` effort and above these two think before almost every reply. For Claude Fable 5.2, Anthropic's testing found that an instruction to answer directly without deliberating did not stop thinking at `medium` effort and above, which is why effort is the control to use.